Priya teaches an evening course on building agents and wants to show her students a real instruction file that tells an agent how to choose among vendors. She remembers one from an Anthropic event but not where it lives or whether her class could send in improvements.

The file she wants is the `supplier-selection` skill, a SKILL.md file in Anthropic's GitHub repository anthropics/cwc-workshops, in the folder `agent-decomposition/.claude/skills/supplier-selection/`. It belongs to StockPilot, Workshop W5 at Code with Claude 2026, which is built around an inventory-management agent for an outdoor-gear retailer. She can fetch it this way:

```bash
git clone https://github.com/anthropics/cwc-workshops && cd cwc-workshops/agent-decomposition
```

Her students should not plan on submitting changes. The workshop's README carries the notice "Workshop materials. Not maintained and not accepting contributions."